Every Monday, a sales development rep named Hamid faces a spreadsheet of four hundred company names and has to pick where to begin. He often ends up writing to people without any real reason for contacting them now.

The Humantic AI plugin for Claude offers the `prospecting` skill for this weekly choice. It produces a short list of accounts and people to work during the current week, ranked in order. Every name on the list comes with a specific reason to reach out, which is the part Hamid has been missing. The plugin's listing gives "who should I prospect this week" as the kind of request the skill is meant for, so Hamid can type that question to Claude once the plugin is added. Like the plugin's other skills, it uses the connection to Humantic AI at mcp.humantic.ai.